The General Legal connector, listed in the Claude marketplace, links Claude to the law firm General Legal. It covers three steps of a contract review: a user submits a contract for attorney review, answers the questions that the attorneys raise, and gets the redlined document back. All three steps happen without leaving Claude.